**Q: How would I make a Claude Code skill that fills in a template file, say for API docs?**

The claude-automation-recommender skills reference gives an example custom skill, api-doc, that does this. Its folder, `.claude/skills/api-doc/`, holds `SKILL.md` and a bundled `openapi-template.yaml`. The `SKILL.md` reads:

```yaml
---
name: api-doc
description: Generate OpenAPI documentation for an endpoint. Use when documenting API routes.
---

Generate OpenAPI documentation for the endpoint at $ARGUMENTS.

Use the template in [openapi-template.yaml](openapi-template.yaml) as the structure.

1. Read the endpoint code
2. Extract path, method, parameters, request/response schemas
3. Fill in the template with actual values
4. Output the completed YAML
```

The endpoint arrives through `$ARGUMENTS`, and a link points Claude to the template. The numbered steps have Claude read the endpoint code, extract the details, fill in the template with actual values and output the completed YAML.